**Wrong content type on a Bedrock stream in Claude Code**

When Claude Code gets a streaming response from Bedrock whose content type is not the expected one, it raises an error in the network category. The text names both the type on the response and the type Claude Code wanted: `Bedrock streaming response has content-type "..."; expected "application/vnd.amazon.eventstream"`. The value that satisfies the check is `application/vnd.amazon.eventstream`.